At a hotel chain, a developer is filling in a vendor-review form for an internal revenue-forecasting assistant built on Claude Platform. The form asks about the release status of Anthropic's safeguards program and which contract governs it, and he has left both fields blank.

Enterprise Frontier Safeguards (EFS) is in beta, so that is the status to record. It is available under the company's agreement with Anthropic. Examples of such agreements are:

- the Internal use only terms
- the Commercial Terms of Service, at https://www.anthropic.com/legal/commercial-terms
- the Service Specific Terms, at https://www.anthropic.com/legal/service-specific-terms

He can list the beta status and point reviewers to the company's own agreement with Anthropic. This holds for applicants on Claude Platform, Claude Platform on AWS, and Claude Models on Google Cloud (Anthropic managed), the platforms where companies apply through Anthropic's Verification Portal.